**Q: I'm following Anthropic's "Agents that remember" workshop but would rather click than type. How do I start a dream from the Console?**

A: In the "Agents that remember — Memory stores and Dreaming" workshop (Code with Claude 2026, in anthropics/cwc-workshops), you go to `https://platform.claude.com/workspaces/<workspace>/dreams` and press **Dream**. A dream is a batch job that reads a memory store and past session transcripts and writes distilled memories into a new store. The form takes session IDs as a comma-separated list, which you can print and paste in:

```bash
echo "$HIST1,$HIST2,$HIST3,$SES_C,$SES_D"
```

`HIST1` to `HIST3` are the historical sessions seeded by the bootstrap script, and `SES_C` and `SES_D` are sessions created earlier with the memory store attached. The same Dreams page shows live progress. The workshop's bootstrap step requires your organization to be opted into the research preview.